**Two beta names keep turning up in our MCP tunnel code, one starting with `mcp-client` and one with `mcp-tunnels`. Is one a typo or an older version of the other?**

Both are valid, and they belong to different APIs. MCP tunnels on Claude Platform, which are in research preview, let Claude reach your private Model Context Protocol servers. When a Messages API request calls one of those servers, it uses the MCP connector, so its `anthropic-beta` header carries an MCP connector beta such as `mcp-client-2025-11-20`. The Messages API also accepts `mcp-client-2026-09-15` or `mcp-client-2026-11-21` for this.

The other name, `mcp-tunnels-2026-06-22`, is the beta for the Tunnels API. Keep it for Tunnels API calls, and keep the `mcp-client` beta on the Messages requests that use tunneled tools.